A contractor is assessing a legacy system on a borrowed laptop that has no Python installed. He worries the run will fail at the end and wants to know what comes afterward.

The code-modernization plugin's `modernize-assess` command finishes by having Claude refresh the report at `analysis/$system/REPORT.html`, where `$system` is the system's name:

```
python3 "${CLAUDE_PLUGIN_ROOT}/scripts/build_report.py" $system
```

The command treats this as a convenience. If the script fails or `python3` is missing, Claude is told to say so in one line and carry on, so the contractor's missing interpreter does not stop the run.

Claude is then to tell the user that the assessment is ready at `analysis/$system/ASSESSMENT.md`, point to the report, and name the next step:

```
/code-modernization:modernize-map $system
```